Ten Claude models can answer with no up-front reasoning on the platforms with the widest support. Seven are Claude Haiku 4.5, Sonnet 4.6, Sonnet 5, Opus 4.5, Opus 4.6, Opus 4.7 and Opus 4.8. The other three need effort at `high` or below: Claude Sonnet 5.5 (`between_tools`), plus Claude Haiku 5.5 and Claude Opus 5 (`disabled`). This Messages API list for turning off thinking holds on Microsoft Foundry (hosted on Anthropic), Claude Models on Google Cloud in its Google managed and Anthropic managed forms, Claude Platform on AWS, Amazon Bedrock (bedrock-runtime) and the Claude API.